**After a model switch, where does the reminder go?**

An application that reminds Claude of something partway through a conversation may move to a model that takes no system messages. The reminder then travels as a text block inside the user message. Staying among models with preserved thinking avoids the problem, as long as the platform offers the feature, because on such platforms all of those models accept it. The feature in question, limited to particular platforms and models, is the mid-conversation system message.